# A planning conversation: a travel research assistant, June 2025

Two developers sketched a trip-planning assistant on the Claude Messages API and matched each requirement to a feature that existed at the time.

**Ines:** Travelers will ask about things that change from week to week, such as festival schedules. How does Claude get current information?

**Tomas:** Through the web search tool. It launched in the Claude API on May 7, 2025, and it let Claude access up-to-date information from the web.

**Ines:** Our own hotel inventory isn't something to search the web for. It sits behind a remote MCP server, a service that speaks the Model Context Protocol.

**Tomas:** The MCP connector covers that. It arrived on May 22, 2025 as a way to connect to remote MCP servers directly from the Messages API. It launched in beta, which belongs in our plan.

**Ines:** Users also paste links to PDF brochures and photos of trail maps. Do we download and base64-encode each one?

**Tomas:** We don't have to. URL source blocks were added to the Messages API on February 27, 2025, for both images and PDFs. The request references the URL.

**Ines:** Last item: splitting trip costs among a group. I'd rather have that computed by a program.

**Tomas:** The code execution tool launched in beta on May 22, 2025, and let Claude run Python code in a secure, sandboxed environment. Python is the one language in this version.

That last limit changed afterward. On September 2, 2025, v2 of the code execution tool launched in beta and replaced the Python-only tool with Bash command execution and direct file manipulation.